Finish the migration is the last step for each design system moved from standalone Claude Design (claude.ai/design) into Claude. The owner of that design system opens it, selects Finish the migration and sends the request to Claude. When a message says the request was copied, the owner pastes it into a conversation with Claude and sends it there. Claude then reorganizes the files so that every section can be previewed and edited on the design system's page. Changes remain possible before this step by asking Claude to make them. Design systems are in beta on Pro, Max, Ultra, Team and Enterprise plans.